**Connect tokens pasted in as setup tokens**

A connect token that an install uses, stored by mistake as the setup token of a Claude Enterprise MCP tunnel, is replaced, not revoked. Like any API key or token stored in error, it remains valid. For other misplaced credentials, revocation cuts off everything else that relies on them, so look for those uses first and then have the credential revoked. If the stray item is another tunnel's setup token, it appears on that tunnel's page. Research preview tunnels need release 3.0.0 or later.